**Decision guide: which URL receives a Claude `count_tokens` request?**

Claude's beta Token Count API tells you how many tokens a Message holds without creating it. On the Claude API the call is `POST https://api.anthropic.com/v1/messages/count_tokens`. Cloud platforms use their own hosts and path prefixes, so the right address follows from where you run Claude.

**Amazon Bedrock** users POST to a regional host whose path starts with `/anthropic`:

```
https://bedrock-mantle.$AWS_REGION.api.aws/anthropic/v1/messages/count_tokens
```

**Claude Platform on AWS** is also regional, yet its host differs and its path has no `/anthropic` prefix:

```
https://aws-external-anthropic.$AWS_REGION.api.aws/v1/messages/count_tokens
```

**Google Cloud (Anthropic managed)** needs two values of yours inside the path, the project and the workspace ID, with the location set to `global`:

```
https://claude.googleapis.com/v1/projects/$ANTHROPIC_GOOGLE_CLOUD_PROJECT/locations/global/workspaces/$ANTHROPIC_GOOGLE_CLOUD_WORKSPACE_ID/invoke/v1/messages/count_tokens
```

**Microsoft Foundry** places your resource name in the host, includes `/anthropic` in the path, and authenticates with the header `api-key: $ANTHROPIC_FOUNDRY_API_KEY`:

```
https://$ANTHROPIC_FOUNDRY_RESOURCE.services.ai.azure.com/anthropic/v1/messages/count_tokens
```

Working backward from an unfamiliar URL is just as quick. All four end in `/v1/messages/count_tokens`, and the segment before it identifies the family. `/anthropic` points to Amazon Bedrock or Microsoft Foundry, which the hosts `bedrock-mantle` and `services.ai.azure.com` tell apart. `/invoke` marks Google Cloud (Anthropic managed). An `api.aws` host followed directly by `/v1` is Claude Platform on AWS. Having an AWS account and region does not settle the choice, because Amazon Bedrock and Claude Platform on AWS are separate targets with separate URLs.